The environment key (`sk-ant-oat01-...`, generated in the Console and supplied as `ANTHROPIC_ENVIRONMENT_KEY`) is the credential that a worker uses in a Claude Managed Agents self-hosted environment. It does not authenticate the work-queue `stats` and `stop` calls. Those are control-plane calls that take `x-api-key` together with the `managed-agents-2026-04-01` beta header. Because the API key is organization-scoped, send them from outside the worker host, where the agent's tool calls can't reach it.